**Q: I already have a personal Claude account under my work email. If I join my company's Team organization through the invite link, am I forced to give it up?**

Usually not. When you join a Claude Team or Enterprise organization by invite link and a personal account already exists on the same email address, you have two options: keep both accounts, or close the personal one.

There's one exception. If your organization has claimed your account, keeping both isn't available to you. The Claude Help Center article "Move your personal Claude account to a Team or Enterprise organization" has more on this situation.